CONTRIBUTING.md for the partner-built Zoom plugin, in the GitHub repository anthropics/knowledge-work-plugins, closes with a licensing term for the Zoom Developer Platform Agent Skills. It reads: "By contributing, you agree that your contributions will be licensed under the MIT License." The act of contributing is therefore what the guide treats as agreement to that license.